An infrastructure team has decided that Claude should be able to create tokens in their Google Cloud project, but those calls are refused with HTTP 403. Their admin, Beatriz, hunts for a switch that lifts the restriction on the existing setup.

In Claude Tag, the restriction is **Block requests that mint new credentials**, and it is chosen when a Google Cloud identity is connected through **Federated agent access**. Turning it off means connecting the identity afresh:

1. Review the identity's IAM permissions first. The block is a safeguard on top of IAM and not a replacement for it.
2. In the **Cloud roles** table, click **Remove** in the identity's row.
3. Connect the identity again with the **Block requests that mint new credentials** checkbox cleared.

Beatriz can make this change as an organization Owner, or as an admin with full Claude Tag management permission.